**What does Atlassian plan to work on next with AI agents?**

Anthropic's customer case study on Atlassian says the company's next steps rest on two problems it wants to keep solving for customers: their workflows and their context. Workflows are the processes customers already run in Atlassian products such as Jira and Confluence. Context, as Atlassian's Head of AI Sherif Mansour describes it, is "really just the knowledge they have everywhere." The case study treats the two differently. Workflows already exist, so the task is finding steps inside them where an agent can help. Context is presented as the more durable problem, and it is the one addressed by Teamwork Graph, Atlassian's connected map of objects across a customer's apps.